**Q: Was the Builder stage at Code with Claude: Extended San Francisco aimed at engineering teams with formal computer science backgrounds?**

No, Anthropic's premise for it ran the other way. Describing the Builder stage at the May 7, 2026 event, Anthropic wrote: "You don't need a CS degree or an engineering team to ship real software anymore. You need a problem you understand and the will to solve it." The stage was billed as showing working demos, real code, and the techniques behind each. It belonged to an event held just for independent developers and early-stage founders.